**We turned on the connector restriction in Claude Enterprise this morning, so I figured any work Google Drive accounts linked to personal Claude accounts got cut off. Correct?**

That's not how it works. "Restrict verified-domain connectors to your enterprise" applies only to new connection attempts and doesn't disconnect existing connections. If an employee connected a work Google Drive account to a personal Claude account before you enabled the setting, that connection stays connected.

What changed this morning concerns future attempts. A Claude account outside your Enterprise organization that now tries to connect a supported service using an email address on your verified domains is blocked at sign-in, provided the service shares the account identity that Claude needs for the check.